# How to separate tenant storage and network access in the Claude Agent SDK

These steps apply when one container runs Claude Agent SDK sessions, in TypeScript or Python, for several tenants. They cover directories, transcripts and outbound traffic.

**1. Create two private directories per tenant.** One is the config directory: set `CLAUDE_CONFIG_DIR` to it in the `env` option, which stops tenants from sharing the global config at `~/.claude.json`. The other is the working directory: pass it as `cwd`, explicitly, on each `query()` call. No other tenant may be able to read either path.

**2. If you pass a `SessionStore`, partition it.** A `SessionStore` is an adapter that mirrors session transcripts to durable storage. Give every tenant a storage location of its own, for example a separate key prefix in the adapter.

**3. If you don't pass one, consider shorter transcript paths.** Transcripts are written to `projects/` under `CLAUDE_CONFIG_DIR`, and setting `CLAUDE_CODE_PROJECT_DIR_NAME` in `env` keeps those paths short. The option has three conditions:

* Each config directory serves one working directory.
* No `SessionStore` is passed.
* The SDK is TypeScript Agent SDK v0.3.234 or later, or Python Agent SDK v0.2.140 or later.

**4. Set egress rules per tenant.** At the proxy that carries outbound traffic, apply rules that differ by tenant, such as distinct outbound IPs, credentials or domain allowlists. A compromised tenant then cannot use another tenant's outbound policy to exfiltrate data.

Settings and auto memory need their own controls: an empty `settingSources` (`setting_sources` in Python) and `CLAUDE_CODE_DISABLE_AUTO_MEMORY=1` in `env`.